`token` is the field of the join config that carries the Video SDK JWT in the Zoom plugin's React Native Video SDK join pattern. The Zoom plugin is a partner-built Claude plugin in the anthropics/knowledge-work-plugins repository. In its pattern the backend signs the JWT, and the app places it in the config object handed to `zoom.joinSession`. The plugin's example marks the spot with the placeholder `<VIDEO_SDK_JWT>`:

```ts
await zoom.joinSession({
  sessionName: 'my-session',
  token: '<VIDEO_SDK_JWT>',
  userName: 'Mobile User',
  audioOptions: { connect: true, mute: false },
  videoOptions: { localVideoOn: true },
  sessionIdleTimeoutMins: 40,
});
```